Wanting both a cached system prompt and a fresh instruction for Claude need not force a choice. In the Anthropic Python SDK, leave the long-lived prompt in `system` as a text block flagged for caching, then build `messages` from the prior turns, the latest user message and, last, the instruction under the `system` role. That final entry is a mid-conversation system message; it preserves the cached prefix and is accepted only by models that support it.

```python
client.messages.create(
    model=MODEL_ID,
    max_tokens=16000,
    system=[{"type": "text", "text": STABLE_SYSTEM, "cache_control": {"type": "ephemeral"}}],
    messages=history + [
        {"role": "user", "content": user_message},
        {"role": "system", "content": "Terse mode enabled - keep responses under 40 words."},
    ],
)
```